The Claude Startup Stack, a set of tool benefits for members of Anthropic's Claude Startups program, offers discounts and credits worth up to $45,000. That number is the combined maximum value of all the offers at partner list prices as of September 2026. Actual value depends on which offers a company redeems, its plan, and its team size. Partners provide the offers subject to their own terms, and a company may not be able to receive or combine all of them.